**Q: Where's the switch for Plan Mode in Claude Code?**

It's in the Shift + Tab menu, the same shortcut that cycles through Claude Code's permission modes (Manual, Auto-accept, and Auto). Start Claude Code in your project by running:

```
claude
```

Then press Shift + Tab until the status bar shows "plan mode on". That status bar text is your confirmation, so look for it before you enter your prompt. With Plan Mode on, Claude reads files and runs shell commands to analyze your codebase, without editing your source files, and returns a detailed plan that it can execute.